# Worked example: a new organization without a Primary Owner

Dana is a tenant administrator for her agency's Claude for Government deployment. The agency wants a separate organization, meaning a workspace with its own users, seats and settings, for its grants office. Nobody has decided yet who will lead it.

**Creating it.** Dana goes to the **Organizations** page and expands **Add organization**. The form asks for three things. She types "Grants Office" as the **Name**, selects a **Billing account** to supply credits and seats, and leaves **Primary Owner email (optional)** empty. Grants Office appears in the organization list immediately.

**Running it herself.** Because she left the email field blank, Dana manages the organization herself. She clicks "Grants Office" in the list, which opens its organization admin view. In that view she acts as an Owner of Grants Office and can manage its users, seats and settings.

**Bringing people in.** Among the steps needed before anyone can use the organization is a routing rule. Dana adds one on the **Identity and access** page so that grants staff are placed in Grants Office when they sign in or are provisioned. Some of them are already in another organization, and a routing rule can move those people too.

**Naming a Primary Owner.** After people have joined, the agency picks Luis to lead. Grants Office does not manage its own billing account, so Dana opens its **Users** page and makes Luis Primary Owner.